# Timeline: How Grafana Labs Arrived at a Multi-Agent Assistant

**From 2014.** Grafana Labs has worked on data visualization since this year. Its observability stack includes Mimir for metrics, Loki for logs, Tempo for traces and Pyroscope for continuous profiling, alongside Grafana itself for visualization.

**First AI stage.** Maurice Rochau, Senior Product Manager at Grafana Labs, said the company's AI evolution progressed in stages. It began with traditional methods to forecast and to detect outliers.

**Second AI stage.** Grafana then moved rapidly into generative AI, producing auto-summaries for incidents and explanations of flame graphs. Rochau said these tasks "were mostly single prompt, single action, single outcome."

**The turn to agents.** The team recognized that observability challenges called for something more sophisticated: solutions that combine context with prompts, execute multiple actions and drive various outcomes simultaneously. For the multi-agent system it built, Grafana Assistant, the team picked Claude Sonnet 3.7 and Claude Haiku 3 as the main models. Rochau said the first tackled the more technically complex tasks and the second handled simpler summarization. Anthropic's Grafana case study noted that the Sonnet model was soon to move to version 4.

**Build period.** The same case study reported that prototypes were built in under one week and that a full private preview followed in under eight weeks.

**Plans at the time of the case study.** Grafana planned to explore Model Context Protocol integrations further, looking for deeper capabilities that would give customers more tools for solving observability challenges. Rochau predicted, "AI will greatly shape the observability space," with agents sifting through incidents and data while people concentrate on delivering fixes.